A theater's ticketing developer wants a trial run of a seating-plan agent to show just three behaviors: print what the agent says, report problems, and stop when the session goes quiet.

With the Anthropic CLI (`ant` 2.14.1 or later) and `jq`, a short loop does this for a Claude Managed Agents session. It assumes `$stream` is a file descriptor holding `ant beta:sessions:events stream`, opened with `--format jsonl` and `--transform '{type,text:content.#(type=="text").text,err:error.message}'`.

```sh
while IFS= read -r -u "$stream" event; do
  case $(jq -r .type <<<"$event") in
    session.status_idle|session.status_terminated) break ;;
    session.error) printf '\n[Error: %s]\n' "$(jq -r '.err // "unknown"' <<<"$event")" ;;
    agent.message) jq -r '.text // empty' <<<"$event" ;;
  esac
done
```

`jq -r .type` picks the branch. Idle or terminated status ends the loop, `agent.message` prints its text, and `session.error` prints its message while reading continues. Other event types match no branch and print nothing.